**A mostly blank scan can still be expensive on the Claude API**

A high-resolution scan with three lines of text bills as many input tokens as a dense chart of the same dimensions. Claude API vision tokenization counts pixel area, at about one token per 28×28 pixels, and ignores information content. Images and PDFs should be shrunk in advance to the resolution the job actually requires. When no better target is known, 1280×720 is a safe choice and holds an image to around 1,200 tokens. Confirm the formula in the Vision docs, since these figures describe the current one.